To ask a question about anything in a workspace and receive an answer from the whole knowledge base plus connected apps, Notion users turn to Enterprise Search. Filling in database fields automatically is the job of Autofill, while creating and refining content falls to AI Writer. Anthropic's case study says Claude powers all three everyday features, and quotes co-founder Simon Last explaining that Notion's retrieval system is integrated across the platform, writing assistance included.